An identifier beginning with `ccpool_` is the ID of a Claude Code self-hosted environment, and it is carried in the `pool_id` field. The naming differs by place. When you configure the runner, the process that executes cloud sessions on your hosts, CLI flags and environment variables say `environment`, for example `--environment-secret-file`, although the deprecated spellings are still accepted. When you read metric series or certain API fields, the same thing goes by the term `pool`. Self-hosted environments are available to Team and Enterprise plans as a public beta.